**Three tool families in the Vani by Zoho plugin for Claude, compared**

Beyond its diagram tools, the Vani by Zoho plugin for Claude lists tools in three other areas: databases, files and media, and the management of Spaces, teams, members and sharing. "Space" is the name that Vani's Claude marketplace listing uses for the workspace a user builds. The three families differ in size and in how their tools are named.

*Database tools: four.* Every name starts with the same stem, `createDatabaseTable`. That stem is a tool by itself, and three longer names extend it: `createDatabaseTableColumn`, `createDatabaseTableQuery` and `createDatabaseTableRecord`.

*File and media tools: three.* This is the smallest family. Each name joins the verb create to a single noun, giving `createFile`, `createPicture` and `createAudio`.

*Space, team, member and sharing tools: nine.* The largest of the three families is also the only one with a second verb, accept. Four names mention a Space: `createSpace`, `createSpaceMembers`, `createSpaceRequest` and `acceptSpaceRequest`. Three mention a team: `createTeamMember`, `createTeamRequest` and `acceptTeamRequest`. The last two are `createEditionMember` and `createExternalShare`.

Two naming details are easy to miss. The request tools come in create and accept pairs, once for Spaces and once for teams. The member tools differ in number: `createSpaceMembers` is plural, while `createTeamMember` and `createEditionMember` are singular.